A craft brewery's planning tool has Claude run scripts that scale recipes to different tank sizes. To decide whether a run worked, the developer scans Claude's written reply for words such as "error" and "failed". A reply that mentions "rounding error" gets flagged wrongly.

The Claude API gives a direct signal. With the code execution tool, declared as `{ "type": "code_execution_20260120", "name": "code_execution" }`, Claude can run shell commands in a sandboxed container through `bash_code_execution`. The output comes back in a `bash_code_execution_tool_result` block, and the `return_code` in that block indicates success or failure.

The planning tool should go through the response, find each `bash_code_execution_tool_result` block and check its `return_code`. The `text` blocks are Claude's explanation, so they belong on the brewer's screen, not in the success check.